In an Electron desktop app that embeds Zoom meetings with the Zoom Meeting SDK, authentication follows initialization and precedes joining or starting a meeting, while cleanup comes last, after the in-meeting stage. Written out, the order is `init -> auth -> join/start -> in-meeting -> cleanup`. That sequence is the summary of the Lifecycle Workflow document, the first item in the "Start Here" list of `zoom-meeting-sdk-electron`, a skill in the partner-built Zoom plugin in Anthropic's knowledge-work-plugins repository.